**Custom `headers` on OAuth requests in the MCP Inspector**

A server's custom `headers` in the MCP Inspector are also sent on OAuth requests to that server's own origin: protected-resource and authorization-server discovery, client registration, the code exchange, refresh and revocation. This keeps a deployment that routes by header, such as `X-Environment: staging` selecting a tenant on one hostname, consistent between its MCP endpoint and the OAuth endpoints beside it. The headers never go to any other origin, because an authorization server elsewhere was named by the server under test, and custom headers often carry credentials.